A 54% increase in solves per hour is the largest of three changes that Anthropic's case study of Assembled records for one customer at the 5-month mark. Over the same period, escalations fell by 20%, while the customer satisfaction score (CSAT) for AI-powered responses rose by 18%. The product in use was Assembled Assist, which relies on Claude, and the customer was Honeylove.